Ines is writing a mod for Claude Code and loads its folder with `--plugin-dir`. In her terminal, code edits are picked up as she saves them. In the non-interactive session her test harness drives with several prompts, the old code keeps running.

This is the default behavior. Mods in skills directories reload in sessions that take more than one prompt, non-interactive sessions included. Mods in `--plugin-dir` directories reload only in interactive terminal sessions.

`CLAUDE_CODE_PLUGIN_DIR_WATCH`, which requires Claude Code v2.1.287 or later, controls whether a mod reloads when its code changes. A value of `1` makes `--plugin-dir` mods reload as skills-directory mods do, so Ines sets it in the harness:

```bash
export CLAUDE_CODE_PLUGIN_DIR_WATCH=1
```

A value of `0` turns reloading off everywhere, for skills-directory mods as well.